**Q: My understanding is that a Claude Security patch has to answer three separate questions about the change, while a declined finding might list only one or two. Correct?**

Yes. In the Claude Security plugin for Claude Code, the `claims` field of a unit in `patches.json`, the fix job's working record, holds `targeted`, `no_new_vulnerability` and `behaviour_unchanged`. Each claim is `{state, evidence}`, and `state` is `CONFIDENT`, `NOT_CONFIDENT` or `UNSURE`. A unit with status `patch_written` needs all three claims. Other units carry only the claims the verifier stated, so a declined unit may show just one:

```json
"claims": {
  "behaviour_unchanged": { "state": "UNSURE", "evidence": "no test covers the download handler and three callers pass paths I could not trace" }
}
```